**SKILL.md and the directory rule for `POST /v1/skills`**

SKILL.md is the file that every upload to the Claude API's Create Skill endpoint (`POST /v1/skills`) has to contain. It must sit at the root of the Skill's top-level directory. The endpoint adds a second condition on the `files[]` form field, which holds the uploaded files: every file in it must belong to that same top-level directory.